**GoodMem Plugin: Questions and Answers on Providers and Credentials**

GoodMem is a Claude plugin that gives AI agents memory built on vector embeddings, which are numeric representations of content. The answers below reflect its marketplace listing.

**Which model providers does GoodMem work with?**
Its supported providers include OpenAI, Cohere, Voyage, Google, Jina, Anthropic and Mistral. The listing names them as providers for embeddings, language models and rerankers, the last being models that reorder search results.

**What happens when a provider key is missing?**
Credentials for SaaS providers are validated before API calls are made, and a missing key produces a clear error message.

**How are the GoodMem credentials themselves supplied?**
After installation, one option is to set the environment variables `GOODMEM_BASE_URL` and `GOODMEM_API_KEY`.

**Is there a way to configure it without environment variables?**
Yes. Saying "configure GoodMem" sets the credentials interactively in chat.

**How many models does GoodMem know about already?**
A built-in registry contains 79 models, made up of 34 LLMs, 29 embedders and 16 rerankers. From a model identifier, it infers provider type, endpoint and dimensionality automatically.

**Where does a new user find help?**
The slash command `/goodmem:help` gives setup guidance. Two further commands serve as references: `/goodmem:python` for the Python SDK documentation, and `/goodmem:mcp` for the full reference to the plugin's MCP (Model Context Protocol) tools.